**Q: A user attached a file in Claude for Word, but I can't find it anywhere in that turn's trace. Are uploads logged at all?**

They are recorded, but in a separate trace. With either sign-in path, Claude Enterprise (OAuth) or a direct provider such as Bedrock, each file a Claude for M365 user attaches produces a `file.upload` span whenever your OpenTelemetry collector receives spans. That span is a separate root with its own trace ID, so it does not appear under the turn's `agent.query` root span.

Correlate it to a turn by `session.id` and timestamp. The span carries `session.id` and, with a Claude account or Claude for Government sign-in, `user.email`.